A bucket with the `draining` status is customer-owned storage on Claude Platform that workspaces no longer use. The status doesn't take the bucket out of Anthropic's daily check. A `draining` bucket can therefore still trigger `external_storage.failed` when it fails the check, and `external_storage.recovered` when it passes again afterward. These are organization webhook events (beta, Claude API), and they're received only by an organization that has organization webhooks turned on.